Changing the status of an outbound campaign in Zoom Contact Center uses the same granular OAuth scope as editing the campaign itself: `contact_center:update:outbound_campaign:admin`. Likewise, one scope, `contact_center:read:outbound_campaign:admin`, serves for listing campaigns and for fetching a single one. Creation needs `contact_center:write:outbound_campaign:admin` and deletion needs `contact_center:delete:outbound_campaign:admin`. These mappings come from the Campaigns table in the Zoom plugin's `granular-scopes.md` (anthropics/knowledge-work-plugins), where the resource is named `outbound_campaign`.